The Interactive Brokers (IBKR) integration lets a user prompt Claude to draft trade instructions. An example prompt from its Claude marketplace listing is "Buy 100 shares of AAPL at a limit of $200", with the symbol given for illustration only. The drafted instructions are sent to the user's IBKR account for that user's review and approval. According to the listing, "Claude never submits orders directly to the market."